A sandbox template describes the setup for agent sessions, while a session is the stateful run of an agent inside a managed cloud sandbox. The Claude API gives each its own beta API. Templates are configured through these endpoints of the Environments API:

```
POST /v1/environments
GET  /v1/environments
```

The stateful runs use these endpoints of the Sessions API:

```
POST /v1/sessions
GET  /v1/sessions/{id}/events/stream
```